**Human oversight in the AI-native SDLC**

An AI-native software development lifecycle (SDLC), as Anthropic describes it in "The path to an AI-native SDLC: where and how to start" (December 17, 2026), keeps people involved at every stage. The article frames their involvement in three ways: by task, by risk and by maturity.

The division by task pairs Claude's work with human decisions. Claude drafts the intent, which states what to build, and a person accepts it. Claude writes the spec for a person to sign off. Claude plans and then writes code, with a person approving the plan. Running tests and fixing failures falls to Claude, and a person checks the results. Claude reviews every pull request (PR), while a person approves the PR and the release. Claude diagnoses incidents, and a person decides what to fix. Issues from production feed back into planning.

The division by risk has three tiers, ordered from lower to higher. Prototypes and throwaway scripts are examples of exploration code, where people review the output. Small, well-tested changes are examples of routine code, where people review test results and findings. Payments and authentication are examples of critical code, where human review covers every step from spec to release.

The division by maturity also has three levels, which a team uses to determine its current stage and its desired end state. Generally, people prompt at Crawl, people approve at Walk, and people set limits and/or policies at Run.